Searching through every field of the agent definition, a developer at a karaoke venue chain cannot find the switch a teammate mentioned for tools that work asynchronously. He has been looking in the struct passed to `client.Beta.Agents.New`.

The minimal Claude Managed Agents pattern in the Go SDK sets it when the session starts. `anthropic.BetaSessionNewParams` has an `AsyncTools` field whose type is `anthropic.BetaManagedAgentsSessionAsyncToolsParamsUnion`. That type is a union, a struct with `Of...` variants, and its `OfEnabled` variant turns async tools on through a pointer to an empty struct:

```go
session, err := client.Beta.Sessions.New(ctx, anthropic.BetaSessionNewParams{
    Agent:         anthropic.BetaSessionNewParamsAgentUnion{OfString: anthropic.String(agent.ID)},
    EnvironmentID: environment.ID,
    AsyncTools: anthropic.BetaManagedAgentsSessionAsyncToolsParamsUnion{
        OfEnabled: &anthropic.BetaManagedAgentsSessionAsyncToolsEnabledParams{},
    },
})
```

The agent and the environment referenced here have to be created beforehand.